Producing a first version of a press release, case study, landing page, email newsletter, social media post, or blog post in Claude Cowork is a job with a dedicated skill. That skill applies channel-specific formatting and adds SEO recommendations to the draft. It ships in the Marketing plugin, and its name is `/draft-content`.